**How to go from two .h5ad files to a trained scVI model**

These steps follow the scRNA-seq integration reference in the scvi-tools skill of Anthropic's bio-research plugin (repository anthropics/knowledge-work-plugins). scVI is an unsupervised model for batch correction.

**1. Load, annotate and combine.** Read each dataset, record its batch, and concatenate. The workflow runs on raw counts, so normalized data is recovered from `.raw` before the counts are copied into a layer.

```python
import scvi
import scanpy as sc

adata1 = sc.read_h5ad("dataset1.h5ad")
adata2 = sc.read_h5ad("dataset2.h5ad")
adata1.obs["batch"] = "batch1"
adata2.obs["batch"] = "batch2"
adata = sc.concat([adata1, adata2], label="batch")

if hasattr(adata, 'raw') and adata.raw is not None:
    adata = adata.raw.to_adata()
adata.layers["counts"] = adata.X.copy()
```

**2. Keep the highly variable genes.** Select 2000 of them with batch taken into account, then subset the object to those genes.

```python
sc.pp.highly_variable_genes(adata, n_top_genes=2000, flavor="seurat_v3",
                            batch_key="batch", layer="counts")
adata = adata[:, adata.var["highly_variable"]].copy()
```

**3. Register the data and create the model.** Registration names the counts layer and the batch column. In the constructor, `n_latent` sets the number of latent dimensions and `n_layers` sets the depth of the encoder and decoder. The value `"nb"` for `gene_likelihood` means negative binomial, and `"zinb"` is the other option given.

```python
scvi.model.SCVI.setup_anndata(adata, layer="counts", batch_key="batch")
model = scvi.model.SCVI(adata, n_latent=30, n_layers=2, gene_likelihood="nb")
```

**4. Train and inspect.** Training is capped at 200 epochs, with early stopping switched on at a patience of 10 and a batch size of 128. The last line plots the training history.

```python
model.train(max_epochs=200, early_stopping=True,
            early_stopping_patience=10, batch_size=128)
model.history["elbo_train"].plot()
```